`onUserShareStatusChanged` is the Zoom Video SDK delegate callback that the Zoom plugin's Windows example class `ScreenShareManager` overrides to react to screen shares. It returns at once when the share action or the user is null. Otherwise it reads `getShareStatus()` and `getShareType()` from the share action and sends the Start, Resume, Pause and Stop statuses to separate handler methods.

```cpp
void onUserShareStatusChanged(
    IZoomVideoSDKShareHelper* pShareHelper,
    IZoomVideoSDKUser* pUser,
    IZoomVideoSDKShareAction* pShareAction) override
{
    if (!pShareAction || !pUser) return;

    ZoomVideoSDKShareStatus status = pShareAction->getShareStatus();
    ZoomVideoSDKShareType type = pShareAction->getShareType();
```